**Can one generic backoff routine cover timeouts, 500s and 429s when removing claude.ai projects through the Compliance API?**

It covers two of the three. For a project in the new projects experience, a Delete project call that times out or returns a 5xx response is repeated with backoff. A 429 has an extra requirement: wait at least the number of seconds given in `retry-after` before calling again, and back off if the 429 comes back. With `retry-after` set to 30, for instance, a backoff step of 4 seconds is too short. All of this assumes the response has no `x-should-retry: false` header. If it does, don't repeat the call, whatever the status. The endpoint is for Claude Enterprise organizations and needs the `delete:compliance_user_data` scope.